`AnthropicGoogleCloudClient` (C#), `Anthropic\GoogleCloud\Client` (PHP), and `Anthropic::GoogleCloudClient` (Ruby) are the SDK clients for Claude Models on Google Cloud (Anthropic managed) in those three languages. When migrating from Claude Models on Google Cloud (Google managed), put them in place of the earlier clients, changing the import as well as the code that creates the client:

- C#: replaces `AnthropicVertexClient`
- PHP: replaces `Anthropic\Vertex\Client`
- Ruby: replaces `Anthropic::VertexClient`